Once a streamed reply finishes, the conversation history still needs the complete assistant turn, including any summary that threshold compaction wrote (Claude Messages API, edit `compact_20260112`, beta `compact-2026-01-12`). That summary lives in a `compaction` block, and subsequent requests must include it. A Python client using `client.beta.messages.stream` collects it after the event loop, inside the `with` block:

```python
message = stream.get_final_message()
messages.append({"role": "assistant", "content": message.content})
```

The call that supplies the accumulated message is `get_final_message()`.